# Timeline of a clean-data-xls Session

The clean-data-xls skill, found in the financial-analysis plugin of Anthropic's anthropics/financial-services repository, lays out a sequence for Claude to follow when cleaning a spreadsheet.

**The request.** A user has data that is messy, inconsistent or needs prep before analysis. The skill lists seven phrases that trigger it. Some are general: "clean this data", "clean up this sheet", "normalize this data" and "this data is messy". Others point at a narrower job: "fix formatting", "dedupe" and "standardize this column".

**Step 1, scope.** The first stage of the four-step workflow establishes which data will be cleaned.

**Step 2, detect issues.** Claude is to examine the scoped data for problems.

**Step 3, propose fixes.** Before anything in the spreadsheet is changed, the skill tells Claude to show a summary table with four columns:

```
| Column | Issue | Count | Proposed Fix |
|---|---|---|---|
```

The headings tie together a column of the sheet, the kind of issue, a count and the fix being suggested.

**Step 4, apply.** Changes begin only at this last stage. Destructive operations carry an extra condition: Claude is to confirm with the user first. The skill names removing duplicates, filling blanks and overwriting originals as operations of this kind.

A user who typed "dedupe" would, under these instructions, see the Column, Issue, Count and Proposed Fix table and be asked for confirmation before any duplicate rows were removed.